**Handoff note to whoever runs the next replay**

You are inheriting our preserved-thinking test for the Claude API. On models that have the feature, such as Claude Fable 5.1 and Claude Fable 5.2, editing earlier turns invalidates the thinking blocks that follow. We replay captured requests with `drop_block_probe.py` to see whether our request-building code makes such edits.

My first run was spotless and worthless. None of the requests sent a thinking block back, and a slice like that has no way to fail. On every run, look at the replayed-thinking count before you look at the score. The script warns when a conversation's maximum replayed-thinking count is zero, and you should take that warning seriously.

You can get the count without sending anything:

```text
python3 shared/preserved-thinking-migration/drop_block_probe.py captures/ --dry-run
```

The output says how many thinking blocks the replay will carry. If the number is low or zero, work through three explanations:

1. The capture is mostly opening requests, which by definition have nothing earlier to replay.
2. The turns were short and the adaptive-thinking model answered without a thinking block. Claude Fable 5.1 often does this at its default effort.
3. Our harness removes thinking before it sends.

A healthy count can still mislead you. Read the model ids that the script prints and confirm they name the target model. Blocks minted by a model without preserved thinking carry no conversation record, so the API has nothing to verify and such a capture will never produce a prefix break.